**Reading the Regulatory Source Catalog**

Anthropic's claude-for-legal GitHub repository contains a plugin called regulatory-legal, and one of its skills, reg-feed-watcher, comes with a reference file named `source-catalog.md`. This Regulatory Source Catalog is a starting list of options. The choice of which sources to watch is made in the plugin's cold-start interview. The catalog's URLs were verified as of May 2026, and because feed URLs change, an entry that stops returning results should be checked again.

Each entry is described by three labels. The first, format, says what a feed returns, and the catalog ranks the possibilities. A JSON API is structured and rated best. RSS or Atom is semi-structured and rated good. An HTML page needs scraping or change detection, and an email-only publisher requires a Gmail or Outlook MCP.

The second label, tier, separates the regulator itself (Primary) from a commentator, aggregator or law firm that summarizes primary sources (Secondary). A secondary item should always be traced back to its primary before anyone treats it as authoritative.

The third label, auth, takes the values None for open access, Key for a free but registered API key, and Paid for a subscription. A ⚠️ mark identifies entries that users or regulators have reported as unreliable or discontinued, and those should be verified before they are configured.

The Federal Register API at `https://www.federalregister.gov/api/v1/documents.json` shows how the labels combine. It is a primary source, a JSON API, and open with no auth. It covers all federal rules, proposed rules, notices and presidential documents, and it returns the abstract, effective date, comment deadline and citation. The catalog says to use it first, since most federal agency documents flow through it.